An instructor at a coding school could not travel to California for Anthropic's event for developers. He still wants to hear the people who build Claude talk about their work, and he wonders whether anything from the event can be watched afterward.

It can. Code w/ Claude 2026 San Francisco, Anthropic's developer conference, was recorded. Anthropic describes the recordings as "Keynotes, demos, and conversations with the teams behind Claude," and says they are ready to replay. Because of this, missing the event in person does not prevent him from watching that material.

One recorded session is "What's new in Claude Code," given by Anthropic's Dickson Tsai on May 6, 2026, and billed as a twenty-minute summary of what shipped, why it was built, and how to get started. Its page on claude.com offers a "Watch recording" option, which the instructor can use to replay the talk.